Not every type in the beta Anthropic Terraform provider can be used with Claude Managed Agents on Amazon Bedrock. A configuration for that offering is restricted to the provider's Amazon Bedrock types. Its provider block drops `organization_id`, identifies the AWS region through `aws_region`, and identifies the AWS account through `aws_account_id`. The line that selects the offering is `platform = "bedrock"`.